A trusted launch policy, a per-call request and a durable audit record are all required before an AI agent gains explicit access to a meeting marked as restricted. Without them the default holds, and the restricted meeting does not appear in agent results. These conditions come from the listing for Minutes Conversation Memory, the local meeting-memory plugin in the Claude marketplace.